**Q: What does a finished cite-check report under claude-for-legal's brief-section-drafter skill?**

It ends with a coverage report. The brief-section-drafter skill in Anthropic's claude-for-legal repository gives this template:

> "Checked [N] of [M] citations. [K] could not be retrieved — verify manually. [J] confirmed. [I] flagged as potential miscitations. [H] flagged as misgrounded (cite exists but doesn't support the proposition)."

The first sentence shows how many of the total citations were checked. The remaining counts cover the cites that couldn't be retrieved and need manual verification, the confirmed ones, the potential miscitations and the misgrounded ones. A misgrounded cite is one that exists but doesn't support the proposition it is cited for.